**Q: New contributor here. I'm drafting an MCP proposal about how the community is organized, and a friend is writing one on best practices. Do we have to write conformance tests?**

Neither of you does, provided the proposals are of the types they sound like. SEP-2484 (created 2026-03-27), which added the conformance test requirement for Model Context Protocol proposals, exempts two whole types. Process SEPs, which deal with governance, workflow and community structure, are one, and yours fits there. Informational SEPs, which offer guidelines and best practices that carry no normative force, are the other, and that suits your friend's as long as it imposes no binding requirements. The test requirement is aimed at Standards Track SEPs that add or change observable protocol behavior.